**Decision guide: does the Grasshopper Bank connector fit the job?**

Four checks show whether the Grasshopper Bank connector for Claude, an MCP server that links Claude to banking data, suits a given piece of work.

**Check the bank.** The connector was purpose-built for Grasshopper Bank customers. For those customers, it places their banking data inside Claude workflows, so the work continues without a switch to another tool.

**Check the question.** Balances can be queried, transaction history can be retrieved, spending patterns can be analyzed and financial trends can be surfaced. Each request is written to Claude in natural language. A customer might ask, "What are my balances?" or "What patterns appear in my spending?"

**Check the tools.** A tool is a named operation that the connector offers, and this one has six of them: `transactions_list`, `scheduled_transfers_list`, `products_list`, `external_accounts_list`, `documents_list` and `accounts_list`. Comparing a task against those six names shows which kinds of banking information the tools are named for.

**Check the goal.** According to its listing in the Claude marketplace, the Grasshopper Bank connector gives deeper visibility into banking operations, speeds up routine analysis and supports financial decisions. A Grasshopper Bank customer whose aim is one of those three outcomes is pursuing what the listing says the connector is for.